# Annotated trace: one addition, two requests to the Claude Messages API

This trace follows a Python application that calls `claude-opus-5-6` with a `calculator` tool. Resumable Messages (beta), which has its own steps for tool use, is not enabled.

**Request 1.** The user asks for the sum of 1234 and 5678. Suppose the response arrives with `stop_reason: "tool_use"`. Claude is calling a tool, so the application runs it and returns the result. Had the response also contained a server tool call without its result block, that call would complete in a later response.

**Request 2.** The history now holds three messages:

```python
messages = [
    {"role": "user", "content": "Calculate the sum of 1234 and 5678"},
    {"role": "assistant", "content": [
        {"type": "tool_use", "id": "toolu_123", "name": "calculator",
         "input": {"operation": "add", "a": 1234, "b": 5678}}
    ]},
    {"role": "user", "content": [
        {"type": "tool_result", "tool_use_id": "toolu_123", "content": "6912"}
    ]},
]
```

The last message carries the `tool_result` and nothing else. A text block placed right after it would establish a pattern of user text following each tool result, and Claude follows that pattern by ending its turn with an empty response.

**Reading the reply.** The expected value is `end_turn`, the most common stop reason, which signals natural completion. It does not guarantee content, though. Sometimes an `end_turn` response is exactly 2–3 tokens with no content, typically because Claude judged the assistant turn complete, especially after tool results. The Python test for that case is:

```python
response.stop_reason == "end_turn" and not response.content
```

One caveat applies to async tools: a call answered with `status: "running"` can be unfinished at `end_turn`, and its result must be sent when it's ready.